When a warehouse query fails, the instruction is to debug and retry, looking at column names, table references and dialect-specific syntax. When it succeeds but returns something unexpected, the instruction is to run sanity checks before going on. Both rules follow the earlier work of exploring the schema for relevant tables and columns, then writing and running SQL. They apply only if a data warehouse MCP server is connected, and they form the data-gathering step that Anthropic's Data Analyst plugin sets for Claude in its `/analyze` skill.